A graduate student in number theory leaves a long multi-agent proof attempt running overnight. In the morning she opens its record of claims and finds every entry only one sentence long, while the running summary fills pages. She wonders whether detail was lost.

The short entries are deliberate. In the siege skill of the math-proof plugin for Claude Code (`/math-proof:siege`), a judge sub-agent plans each round and appends claims to a ledger. Its plan brief tells it to keep ledger lines to one sentence, in this form:

```
PROVED: one-sentence claim — locator
```

The locator is a result file stem such as `round2_q3`. The brief's reason is that the full ledger is carried verbatim into every later round and into the final proof assembly, so it is "the one memory of this attempt that cannot fold away." The summary, by contrast, is rewritten from scratch each round.